**Timeline of a Zoom workshop with breakout rooms**

This sequence draws on the Breakout Rooms reference in the Zoom plugin for Claude, found in Anthropic's knowledge-work-plugins repository. Breakout rooms are the smaller groups into which a host divides a meeting.

**Before the meeting.** The organizer creates it with the REST call `POST /v2/users/{userId}/meetings`. The request's `settings.breakout_room` object holds `"enable": true` and a `rooms` array, where each room has a `name` and a `participants` list of email addresses.

**At the start.** Nothing opens by itself. Rooms pre-assigned this way must be opened manually by the host, and Zoom's REST API offers no way to auto-open them, according to the reference.

**Opening settings.** The Web SDK method for opening rooms is `ZoomMtg.BreakoutRoom.openBreakoutRooms`, configured through an `options` object. A 30-minute session uses `isTimerEnabled: true` to enable the countdown and `timerDuration: 1800`, since the duration is in seconds, while `needCountDown: true` displays the countdown. Setting `isAutoJoinRoom: false` lets participants choose, `isBackToMainSessionEnabled: true` permits a return to the main session, and `waitSeconds` sets the wait before auto-join.

**Midway.** One attendee belongs in a different group. `ZoomMtg.BreakoutRoom.moveUserToBreakoutRoom` handles the switch, given the destination room's ID as `targetRoomId` and the attendee's `userId`.

**Near the end.** A broadcast goes out, with its text in the `message` parameter:

```javascript
ZoomMtg.BreakoutRoom.broadcast({
  message: 'Please return to the main room in 2 minutes',
  success: (response) => console.log('Broadcast sent:', response),
  error: (error) => console.error('Error:', error)
});
```

**Wrap-up.** A call to `ZoomMtg.BreakoutRoom.closeBreakoutRooms` closes the rooms.